One GitHub token is all a developer supplied for an agent that updates tax tables in a payroll product, and they can't see why a second credential would be involved in getting a reviewable change out.

The pull request workflow in Claude Managed Agents has three steps, authenticated in two ways:

1. The agent edits files in the repo mounted by the `github_repository` resource.
2. It pushes the branch through `bash`. An Anthropic-side git proxy authenticates this with the resource's `authorization_token`.
3. It creates the PR with the GitHub MCP server's `create_pull_request` tool, authenticated through the vault.

The two credentials are separate. `authorization_token` is the repo clone token, a GitHub Personal Access Token that needs `Contents: Read and write` to push if fine-grained. The vault, attached with `vault_ids` on the session, holds the GitHub MCP OAuth credential.